Two layers can narrow the set of websites an agent reaches in the Claude Managed Agents beta. One layer belongs to the environment and takes effect under `limited` networking, where `allowed_hosts` applies to `web_search` and `web_fetch` alike. The other belongs to the tools themselves. To hold a documentation assistant to certain sites, or to shut certain sites out, put `allowed_domains` or `blocked_domains` on the toolset `configs` entry.